**`--tail=20` and `--tail=-1` for server logs**

`--tail` sets how much of each server's log `kubectl logs` returns for self-hosted Claude Managed Agents on Kubernetes. With `--tail=20`, you see the end of each server's log:

```bash
kubectl -n cma-server logs -l anthropic.com/role=server --prefix --tail=20
```

Replace it with `--tail=-1` to search the whole log. A Docker Compose deployment has its own command, `docker compose logs migrate cma-server`, which prints the migration log and the server log together. Run it in the Compose directory, where `docker-compose.yml` is.